**Where can I see why my federated login to the Claude API was denied?**

Open the authentication history in the Claude Console: https://platform.claude.com/keys/workload-identity?tab=history. With Workload Identity Federation, a denied token exchange returns only `401` `authentication_error` and the message `Authentication failed`. The actual deny reason is stored on that attempt's history entry.

Two examples of reasons you might find there:

- `match_subject_prefix`: the `sub` claim in your JWT did not satisfy the `subject_prefix` matcher on the federation rule, the configuration that decides which JWTs Anthropic accepts.
- `workspace_id_required`: the rule spans multiple workspaces, and your request did not name one.

Recent entries also show the issuer and rule that were evaluated and the JWT claims that Anthropic inspected.